**`allowManagedDomainsOnly` and `allowedDomains` in a Claude Code policy**

`sandbox.network.allowManagedDomainsOnly` set to `true`, with a `sandbox.network.allowedDomains` list, makes the Claude Code sandbox network proxy refuse hosts not allowed in managed settings. That includes hosts Claude names for a command in auto mode. Keep the list to hosts developers need, because sandboxed commands can send data to any allowed host. The proxy filters by hostname, which can leave room for domain fronting.

```json
{
  "sandbox": {
    "network": {
      "allowManagedDomainsOnly": true,
      "allowedDomains": ["git.example.com", "packages.example.com"]
    }
  }
}
```